Three collaborating labs sequenced the same tissue, and the consortium's computational biologist combined their data. After integration, the cells from each lab still sit apart.

The troubleshooting guide in the scvi-tools skill of Anthropic's Bio-Research plugin lists this as "Batches don't mix" and gives three possible causes: too few shared features, strong biological differences, or technical issues. It proposes four steps. Check gene overlap between batches by printing each batch's gene count. Select more highly variable genes (HVGs), 4000 of them, with `batch_key="batch"`. Train longer, up to 400 epochs. Raise the number of latent dimensions to 50.

```python
for batch in adata.obs['batch'].unique():
    batch_genes = adata[adata.obs['batch'] == batch].var_names
    print(f"{batch}: {len(batch_genes)} genes")

sc.pp.highly_variable_genes(adata, n_top_genes=4000, batch_key="batch")

model.train(max_epochs=400)

model = scvi.model.SCVI(adata, n_latent=50)
```